**Q: I found two architecture overviews for Claude in Excel, PowerPoint and Word with nearly identical titles. Is one a duplicate?**

Neither is a duplicate. The architecture overview for Claude for Excel, PowerPoint, and Word comes in two versions, and the words in parentheses tell them apart. "Claude for Excel, PowerPoint, Word: Architecture Overview (Anthropic first party)" is the Anthropic first-party version. "Claude for Excel, PowerPoint, Word: Architecture Overview (Third party platforms)" is the one for third-party platforms. Pick the version that matches your organization's setup. Both guides are linked from Claude Academy's "Set up and govern Cowork" page.